`user.message` is paired with `user.define_outcome` in only one Claude Managed Agents (beta) situation: an outcome, or graded goal, that is worded generally. "Fixes the reported bug" is an example, since it needs the bug report itself. Send the `user.message` first and the outcome second, and put both in one `initial_events` array, which seeds the session at creation.